From a hotel in Lisbon, a Chicago-based sales rep opens Claude's settings to stop a weekly job that signs in to a leads website. The list of stored passwords has vanished, yet the job ran that morning.

Saved logins, Claude's beta feature for website sign-ins (rolling out gradually on Pro, Max, and Ultra plans), are available only while she's in the US. While traveling, she can't see or manage them until she's back. Scheduled tasks that she already approved keep signing in during that time, so Claude can still act as her on that site.

Two ways of stopping the task remain open from abroad: delete the task, or go to Settings > Account and select "Log out of all devices." After the logout, Claude asks before using any login set to "Always allow," the mode that lets it sign in without asking.